"Handle Revocation Gracefully" is the fifth best practice in the Zoom plugin's OAuth token lifecycle guide. The app checks for error 4741, Zoom's "Token has been revoked" error, then deletes the tokens it has stored for that user and redirects the user to authorize again. The guide's example uses `/auth` as the re-authorization route:

```javascript
if (error.code === 4741) {
  await deleteUserTokens(userId);
  res.redirect('/auth'); // Re-authorize
}
```